Error handling code often needs to tell a monthly spend cap from a per-minute rate limit, since the Claude API reports both with status 429 and only the second is worth retrying. On the Messages API, the error body provides the answer. Read the field `error.details.error_code`: if its value is `enforced_spend_limit_reached`, the usage tier's monthly spend cap has been reached, and the client should stop retrying for now.